SEP-2085, the Model Context Protocol proposal on governance succession and amendment created on 2025-12-05, allows only Lead Maintainers to propose amendments to the project's governance structure. It considered letting any maintainer propose them but did not adopt that option, since it could lead to governance instability. The restriction was chosen to balance stability with the ability to evolve. A proposed amendment still needs approval from two-thirds of all Core Maintainers to take effect. The SEP is Final and describes the design as accepted, without later changes.